A travel writer is drafting a guide to towns on three continents and needs to tell readers what weather to expect in each. Tomorrow's forecast is of little use to him. He needs to look up distant places and learn what their weather has been and what is typical there.

The AccuWeather® plugin for Claude addresses both parts. Its Claude marketplace listing states that users can search any location worldwide, so he isn't limited to where he happens to be sitting. The listing also says users can explore historical weather data and climate normals. Historical data speaks to what happened in the past, and climate normals to what is usual for a place. After adding AccuWeather® to Claude from the marketplace, he can search for each town and explore both kinds of information.